Marisol runs a family dental practice and has noticed that new patients increasingly say they found a dentist by asking an AI assistant or by scrolling a map app. She already pays for a service that measures where her practice shows up, and she would like to ask Claude about those results directly.

The Claude marketplace lists a plugin for this called Local Falcon. It is an MCP server, a connector that gives Claude a set of tools, built for the Local Falcon AI Visibility and local SEO platform. Once Marisol connects Claude to her Local Falcon account, she can track how businesses appear across AI search results and traditional map platforms. To set it up, she opens the Local Falcon listing in the Claude marketplace and selects "Add to Claude", which opens in a new tab.